Suppose that many sessions share one agent in the Claude Managed Agents beta, and you want to try a different system prompt in just one of them. Editing the shared agent isn't necessary. A single session can supply its own `system`, and it can likewise supply its own `model`, `tools`, `mcp_servers` or `skills`. This is a session override, and the stored agent keeps its configuration.